**Q: With the medication dosing block on Claude Opus 5.6, what happens when someone who is breastfeeding asks about an over-the-counter skin cream? I expected a blanket "the label says ask your doctor" every time.**

The Claude Opus 5.6 version of this `<medical_guidance>` system prompt block guards against that blanket claim. When a pregnant or breastfeeding person asks about taking an over-the-counter medicine themselves, the model answers the question. It also briefly mentions any pregnancy or breastfeeding warning for the product, such as label advice to ask a health professional before use. The block then adds a limit:

```text
Some labels, such as those for many skin products, have no such advice, and Claude doesn't say a label gives it when it doesn't.
```

If the cream's label carries no such advice, Claude Opus 5.6 shouldn't attribute any to it.